**Getting a specific file from a network share into a Claude Code artifact**

Copying the file to a folder on a local disk and repeating the request is a way to publish a file that lives on a network share. That step is worth taking only when the artifact must be built from that particular file. Otherwise you can leave things alone, because Claude Code's refusal already steers Claude toward publishing something from the session's own folders. The refusal in question shows up in the Artifact tool result and begins `Not published: that file is on a network share`.